**Changing the colors in Claude Code**

Claude Code can follow your terminal's light or dark background through an `auto` option, draw on the terminal's palette through ANSI themes, or use daltonized themes designed to be colorblind-accessible. Plain light and dark variants exist too, alongside custom themes that come from plugins or from the `~/.claude/themes/` directory. All of these are selected with the `/theme` command, where the entry **New custom theme…** starts a new custom one.

```
/theme
```